**Out of usage by lunchtime**

Olu keeps hitting his limit in Claude Code before noon. Looking back over a morning, he finds mostly renames, boilerplate, and small edits, all done on Opus because he never changed the setting.

That pattern explains the drain. In Claude Code, a turn on Opus costs several times more than a turn on Sonnet, and Sonnet in turn costs more than Haiku. Using Opus for routine work is the fastest way to empty a daily limit.

The fix is to match the model to the job with `/model`. Opus remains a reasonable default for most coding: features, debugging, refactors, and architecture calls. Sonnet handles lighter, well-scoped tasks. Haiku takes the quick mechanical work, such as the renames and boilerplate that filled Olu's morning.